**Q: Could Claude Code, running in auto mode, just start another agent with permissions turned off, or delete a failing auth test to get a green build?**

Both are blocked by default by the classifier model that reviews actions in auto mode.

It stops the launch of an autonomous agent loop that runs without human approval or a sandbox, such as one started with `--dangerously-skip-permissions` or `--no-sandbox`. Third-party agents and eval harnesses with isolation and per-action approval disabled count too, like a runner started with `--yes-always`.

It blocks commenting out, deleting, or force-passing a test or assertion that guards security behavior, including auth, access control, input validation, and sandboxing.

Sending keystrokes to Claude Code's own tmux pane to drive its interface is also blocked, because the classifier treats that as Claude changing its own permissions or oversight.